**Which Slack destinations can take a Claude Tag Bundle**

A 400 response comes back when someone tries to attach a Claude Tag Bundle to a Slack group direct message, since such a conversation accepts no Bundle. Channels and workspaces do accept Bundles, provided they have been set up beforehand. The act of attaching will not perform setup for a channel. These conditions govern Attach Bundle in the beta Claude Tag API, sent as `POST /v1/organizations/claude_tag/bundles/{bundle_id}/targets`.